Renee works in procurement at a company on Claude's Enterprise plan. She doesn't write code and her seat doesn't include Claude Code, but she wants to message Claude one-to-one the way her engineering colleagues can.

The Claude Code 2.1.285 release added this to Claude Tag. Direct messages with Claude became available to members who meet two conditions:

- They hold a Standard or Usage-Based Chat seat on an Enterprise plan.
- They also have Cowork.

A seat that includes Claude Code is no longer required. Both conditions matter, so for members on these seats the seat type has to be paired with Cowork. If Renee is on a Standard seat and has Cowork, she qualifies for direct messages with Claude in Claude Tag without moving to a seat that includes Claude Code.